**The smallest valid subagent definition in the Claude Agent SDK**

To define a subagent in code, you must answer two questions: when should this agent be used, and how should it behave? The answer to the first goes in `description`, written as plain language. The answer to the second goes in `prompt`, which becomes the subagent's system prompt. These two strings are the only required parts of an `AgentDefinition`, so a definition with nothing else is complete. In TypeScript, the definition sits under the `agents` option of `query()`:

```typescript
agents: {
  "test-runner": {
    description: "Runs and analyzes test suites.",
    prompt: "You are a test execution specialist."
  }
}
```